**Q: Options for sending fewer input tokens to the Claude API? Beyond "write less."**

There are three approaches:

1. **Trim it.** Remove what the task doesn't use, resize images to the resolution needed, and clear old tool results or thinking blocks with context editing.
2. **Defer it.** Keep context out of the prompt until the model needs it, which is called progressive disclosure. Tool search does this for tool definitions, and skills do it for instructions.
3. **Make access efficient.** Give the model a narrower way to reach large context, such as a tool that returns only the needed pages or fields, or a CSV mounted into the code execution tool.

Each of these can add an extra call or more tokens downstream. Run your eval on each candidate and let the results decide the shape of your input.